**Q: I'm calling the beta user profiles resource from Go, so I assumed `policy_attestations` would just work. Do I need to turn something on? And how do I take an attestation back?**

A: You do need an extra step. As of version 2.19.0 of the Anthropic Go SDK (anthropic-sdk-go, 2026-12-07), the beta user profiles resource sent no beta value by default, and reading or writing `policy_attestations` required passing the beta value `platform-efs-attestation-2026-11-05` yourself. Each value in `policy_attestations` was either an object or null, and null withdrew that attestation. The eligibility list methods (list, retrieve, download) were the exception: they sent `platform-efs-attestation-2026-11-05` themselves, so calls to them needed no added beta value.